Recording a workflow in Claude in Chrome, the Google Chrome extension for paid Claude plans, takes four steps in the classic side panel:

1. Click the record icon in the extension panel.
2. Perform the steps you want Claude to learn.
3. Stop recording when you are finished.
4. Save the workflow as a shortcut for future use.

This procedure doesn't work when the side panel runs as a Claude Cowork session, since recording is offered only in the classic side panel.